A team that manages several environments, runs complex CI/CD workflows or needs integrated monitoring matches the cases listed under "When to Use This Pattern" in the plugin-structure skill's advanced example, in Anthropic's claude-plugins-official repository. That list also names large-scale enterprise deployments, security-critical infrastructure and team collaboration needs. The pattern it recommends for these cases is the enterprise-grade Claude Code plugin layout shown by `enterprise-devops`.